Engineering work and paperwork can overlap when a company prepares to give its customers zero data retention (ZDR) on Claude. The organization for customer traffic may be half configured and user profile IDs may not yet be on requests, and the company can still obtain the terms. One open question at that stage is whether the company's own usage has to live in a different organization. Acceptance itself depends on a person: an admin who is able to accept the ZDR terms in the Verification Portal.